**Q: We charge teams back for custom skills using Get Skill Usage. Is `estimated_overage_spend` still complete after the November 2026 session change?**

It may not be. For Chat and Cowork unified chats reached by the November 20, 2026 session change, the Claude Enterprise Analytics API did not get the names of some skills that Anthropic did not make, and your own skills are an example. Spend for those skills could leave out those chats. `estimated_overage_spend` could be lower, and `attributed_list_price` could be lower or `null`.

List User Activity was affected too. `distinct_skills_used_count` could omit these skills, so its sum across the `chat` and `sessions` objects of `chat_cowork_unified_metrics` could be lower.